An event-venue booking agent on Claude Sonnet 5.5 checks calendars and catering quotes with tools. The developer wants it to get going without reasoning first, tried `"disabled"` as the `thinking` type, and got a 400 error.

Sonnet 5.5 rejects `"disabled"` and offers another type in the Messages API, `"between_tools"`. It turns off up-front thinking, and progress updates come back with text.

```json
{
  "model": "claude-sonnet-5-5",
  "thinking": {"type": "between_tools"}
}
```

Three limits apply. The type takes no other fields, so adding `display` returns a 400 error. Effort (`output_config.effort`) must be `low`, `medium`, or `high`, because `xhigh` and `max` return a 400 error. And Sonnet 5.5 is the only model that accepts it, so a fallback to any other model needs a different value.